The cold-start-interview skill of the ai-governance-legal plugin (anthropics/claude-for-legal) has Claude propose first tasks once setup ends. One is to triage the use cases mentioned in the interview, giving a risk tier and impact assessment checklist for each. Another is to review a vendor AI agreement in the queue against the team's positions. Two more are conditional: building an impact assessment template from scratch, put at fifteen minutes, if none exists, and drafting an AI policy if the team has none.